A software architect at a credit union is reviewing a colleague's proposal to extend a sample finance chat app. His question concerns the server side: what framework answers requests, what it runs on, and which library is used for Claude.

For the Claude Financial Data Analyst, a quickstart in Anthropic's claude-quickstarts repository, the backend has three listed parts. It uses Next.js API Routes, it uses the Edge Runtime, and it uses the Anthropic TypeScript SDK, published as `@anthropic-ai/sdk`, at version 1.x. Since the frontend is built on Next.js 14, both halves of the application share the Next.js framework. The SDK version has a practical consequence that he should note in his review: v1 of `@anthropic-ai/sdk` is the reason the project requires Node.js 20 or later to be installed.